**Archiving an agent in Claude Managed Agents**

Archiving an agent in Claude Managed Agents is optional, and it is permanent. An agent is reusable across runs, so finishing one run creates no need to archive it. The Claude Cookbook MongoDB Atlas fraud-review example shows this in its Python cleanup: it archives the session and the environment and closes the database connection, but it does not archive the agent.